Hana manages a support desk of twelve people and wants all of them to have Claude follow the same reply procedure. So far she has emailed a ZIP file around and asked everyone to add it.

The procedure is a skill, which gives Claude specialized knowledge and workflows, and the way to distribute it depends on the plan. Claude's Team and Enterprise plans offer three routes. An organization owner can provision the skill for all users through organization settings. Hana herself can share it with colleagues, provided an owner has enabled sharing. She can also publish it to the organization, provided an owner has turned on publishing.

On all other plans (Free, Pro, Max, and Ultra), each person uploads skills to their own account.